`diagnostics.cache_miss_reason.type` should be read only after two `None` checks in the Anthropic Python SDK. Take `r2`, a Claude API response to a request that referenced a previous `id` for cache diagnostics, the comparison that explains prompt cache misses. If `diagnostics` is `None`, no divergence was detected. If `cache_miss_reason` is `None`, the comparison is merely still pending.

```python
diagnostics = r2.diagnostics
if diagnostics is None:
    print("No divergence detected.")
elif diagnostics.cache_miss_reason is None:
    print("Comparison still pending.")
else:
    print(f"cache_miss_reason: {diagnostics.cache_miss_reason.type}")
```